**A note in our team wiki says `claude remote-control` throws `unknown option` whenever a global flag comes first. Still true?**

That note describes Claude Code before v2.1.248. In those versions, `claude remote-control` didn't accept its own flags when a global `claude` flag came ahead of the verb, and the command failed with an `unknown option` error.

Current behavior depends on the global flag. Those harmless to drop, such as `--verbose` or `--model`, are ignored and Remote Control starts. Ones that would restrict or configure the sessions, such as `--settings` or `--mcp-config`, make Claude Code refuse to start with a message that names the flag, and so do flags it doesn't yet recognize as harmless. If you still see `unknown option` in that situation, check whether the installation predates v2.1.248.